`organization_role`, the built-in role field on members returned by the Claude Compliance API's List organization users endpoint, has 11 possible values. They are `admin`, `billing`, `claude_code_user`, `developer`, `managed`, `membership_admin`, `owner`, `parent_org_admin`, `parent_org_owner`, `primary_owner` and `user`. Each member object carries one of these strings.